Suppose you want Claude Code to find a set of instructions and supporting resources by itself and use them to do a particular job more accurately. You package that material as a folder and write a `SKILL.md` file whose frontmatter, the metadata header at the top, carries two fields: `name` and `description`. Claude Code calls this kind of folder a skill.